**We run most of our cost basis work through the TRES Finance plugin for Claude Code. What can't it do over MCP?**

The plugin's tres-cost-basis skill lists five cost basis features that exist in the TRES Finance backend but are not exposed through the MCP GraphQL API, so the skill cannot perform them:

1. The per-wallet reallocation flow.
2. Viewing raw inventory queue details.
3. Short position / loan queue management.
4. Cost basis calculation internals.
5. Internal transfer cost basis mapping, meaning how cost basis carries over between wallets.

For any of these, the skill tells Claude to direct the user to the TRES Finance dashboard or to suggest exporting the relevant cost basis report for offline analysis.